**`Not enough messages to compact.` in Claude Code**

`Not enough messages to compact.` is a response that the `/compact` command, which reduces context size in Claude Code, can return. It means that the conversation has too few turns to summarize. A full context doesn't rule this message out: when a single large paste has filled the context, the turn count can still be too low.